The front desk of a veterinary clinic has one computer login that the morning and evening receptionists share. Each uses Claude Desktop under their own sign-in, and Callum is surprised one evening to find the connectors disconnected after Mia had them working all morning.

The clinic runs a third-party deployment, and Claude Desktop v2.26454.0 (2026-10-06) changed how connectors, the links between Claude and other services, behaved there on a computer login that several people share. Each person kept their own built-in and OAuth connector sign-ins. A different person who signed in started with their connectors disconnected. The earlier person's sign-ins were kept for when they signed in again.

Callum should connect each connector with his own account. Mia's sign-ins have not been erased, and they are there for her when she signs in the next morning.